**Keeping sources and instructions together for a quarterly competitor review**

A team that revisits one competitor each quarter will want the source files and the task instructions to stay attached from one round to the next. In Claude Cowork, the starting point is the working folder, which holds the competitor's materials and your positioning doc and receives the deck and Excel matrix that Claude writes. To keep that material and its instructions attached for repeat use, create a project from the folder.